**Q: My roommate says nobody can tell if AI wrote your cover letter, so I should just generate a stack of them. True?**

Claude Academy's "AI in career planning" lesson, from the AI Fluency for Students course, says the opposite about generic material. Employers recognize generic AI-generated resumes and cover letters immediately, and that makes them ineffective. The lesson doesn't tell you to avoid AI for applications. One of its goals is creating application materials with AI support while keeping your unique voice. The condition is authenticity: anything that represents you, whether you worked on it with Claude or another AI, should remain an authentic picture of you. A stack of interchangeable generated letters fails that test.